**The turn failed, but the status never changed**

After a model refusal or an error, a developer might expect the session to leave `running`. It can stay there even though the agent itself has stopped. The explanation lies in the short scripts from which the agent makes its tool calls: they can remain open past the stop and hold the status in place. This situation is one of the failure cases for async tools, the Claude Managed Agents (beta) setting that lets an agent respond and work while tool calls are pending.